Picking a multi-agent design because it sounds sophisticated, instead of because it suits the problem, is something Anthropic says it has seen teams do. Its advice is incremental. A team begins with the simplest coordination pattern that could do the job, observes the points where that pattern struggles, and changes the design from there. This recommendation opens Anthropic's April 2026 article "Multi-agent coordination patterns: Five approaches and when to use them."